Reading a recipe from a photo, even a handwritten one, calls for optical character recognition, or OCR. Nicole Maffeo's view is that this step matters but that reasoning and extended context matter more. "Claude's real differentiator is its ability to reason through complex, real-world situations while maintaining long-running context and natural conversation," she said. Maffeo co-founded Gambit Robotics, whose cooking device relies on Claude for that photo reading, according to Anthropic's case study.